# Troubleshooting: An MCP Server Can't Find the Record Claude Asks For

These entries apply to an MCP (Model Context Protocol) server that uses handles. A handle is the ID that a tool returns when it creates a record, such as a `cart_id` for a shopping cart, and that Claude sends back in later tool calls.

**A new handle sometimes matches nothing.** An online store keeps each cart in memory for 24 hours and runs three copies of its MCP server. Seconds after Claude creates a cart, `add_item` sometimes reports that no cart matches the `cart_id`. Expiry is not the cause so soon after creation. The call went to a different copy of the server, and that copy's memory doesn't hold the cart. Store carts in a single database shared by every copy.

**All handles stop working at once.** Check whether the server restarted. Records held in memory are lost on restart, and the shared database solves this as well.

**People are surprised that an unfinished cart is gone.** When the server deletes unfinished records after a set time, state that limit in the description of the tool that returns the handle. Claude can then tell people how long they have.

**The conversation stalls after a bad handle.** For a handle that has expired or matches nothing, reply with an error message that tells Claude what to do next.

**Claude can't find yesterday's cart in a new conversation.** The handle stays in the conversation where the tool returned it, and Claude reads it from there. A new conversation doesn't contain it, even when the record is still saved on the server. Provide a tool that lists the signed-in person's records with their IDs, so Claude can look the handle up.